Restricting an agent's subagents or workflows to a predefined list requires that the list have something in it. In the Claude Managed Agents beta, an enabled `subagents` or `workflows` member with inline agents switched off and an empty `predefined_agents` list fails with HTTP 400. Listing an agent avoids that error:

```json
"workflows": {
  "type": "enabled",
  "predefined_agents": ["agent_abc123"],
  "inline_agents": { "type": "disabled" }
}
```

Omitting the switch also avoids it, because the default is enabled. The switch is `inline_agents`, part of the `multiagent_20261001` config.